**How to send Anthropic TypeScript SDK traffic through a proxy on Node.js, Bun or Deno**

The Anthropic TypeScript SDK takes proxy settings in the client's `fetchOptions` object, and each runtime expects a different key there. The examples use a proxy at `http://localhost:8888`.

**Node.js: `dispatcher`.** First install version 7 of `undici`, the package that supplies `ProxyAgent`. Then build an agent from the proxy URL and pass it as the dispatcher.

```bash
npm install undici@7
```

```typescript
import * as undici from "undici";

const proxyAgent = new undici.ProxyAgent("http://localhost:8888");
const client = new Anthropic({
  fetchOptions: {
    dispatcher: proxyAgent
  }
});
```

The version number in the install command matters. The SDK uses the built-in `fetch`, and under Node.js 22 and 24 that `fetch` doesn't work with a `ProxyAgent` taken from `undici` 8.

**Bun: `proxy`.** The URL goes in as a plain string, with no agent object to construct.

```typescript
const client = new Anthropic({
  fetchOptions: {
    proxy: "http://localhost:8888"
  }
});
```

**Deno: `client`.** Import the SDK from `npm:@anthropic-ai/sdk`, create an HTTP client with `Deno.createHttpClient`, and give that object to the SDK. The URL is nested under `proxy.url`.

```typescript
import Anthropic from "npm:@anthropic-ai/sdk";

const httpClient = Deno.createHttpClient({ proxy: { url: "http://localhost:8888" } });
const client = new Anthropic({
  fetchOptions: {
    client: httpClient
  }
});
```

When moving code from one runtime to another, change the key along with the value: Node.js takes an agent under `dispatcher`, Bun takes a string under `proxy`, and Deno takes an HTTP client under `client`.